**We operate self-hosted runners for Claude Code. If a session moves to a different runner while a tool call is in progress, does Claude know about that call?**

Since Claude Code 2.1.309, it does. That release improved self-hosted runner sessions that move to a new runner: Claude sees the tool call that was interrupted.

The interrupted call is marked as outcome unknown. On the new runner, Claude therefore has a record that the call was interrupted, together with a marker that its result is not known. The improvement was listed for the self-hosted runner specifically.